An appended `role: "system"` message carries an instruction change partway through a Claude API conversation without touching the original system prompt. This keeps preserved thinking valid, since the prefix check needs everything before a replayed `thinking` block to remain unchanged. Facts that hold for a single session go in the conversation's first turn instead of a prompt that gets re-rendered. A file is allowed in a system message only when the developer alone controls it. Some models, Claude Sonnet 5 for example, do not accept mid-conversation system messages.